Automatic continue in Claude Code (v2.1.234 or later) waits for a claude.ai usage limit to reset and then resumes the task, but the wait ends without continuing when the conversation changes hands. That covers these actions:

- Switching accounts with `/login`
- Clearing or rewinding the conversation
- Running `/resume` on another session
- Pulling a session with `/teleport`
- Relaunching with `/tui` or `/restart`
- Moving the session to Claude Desktop, a background session, or the cloud